Ines volunteers as the programmer for a community choir's rehearsal scheduler. The choir director has approved access in Zoom, the browser has landed back on Ines's callback URL, and she now holds a `code` value but nothing she can use to call the Zoom REST API.

That value is the authorization code from Zoom's User OAuth flow, and it has to be exchanged for tokens. According to the authentication-flows guide in the Zoom plugin for Claude (Anthropic's knowledge-work-plugins repository), the app sends a POST to `https://zoom.us/oauth/token`:

```bash
curl -X POST "https://zoom.us/oauth/token" \
  -H "Authorization: Basic $(echo -n 'CLIENT_ID:CLIENT_SECRET' | base64)" \
  -H "Content-Type: application/x-www-form-urlencoded" \
  -d "grant_type=authorization_code&code=AUTH_CODE&redirect_uri=https://yourapp.com/callback"
```

The `Authorization: Basic` header carries `CLIENT_ID:CLIENT_SECRET` encoded in base64. The form-encoded body sets `grant_type` to `authorization_code`, passes the code as `code`, and names her app's callback URL in `redirect_uri`.